**All quizzes passed, yet nothing on Your learning**

When a learner has passed the final required quiz of a Claude Academy course and Your learning shows no award, one possible cause is that Academy couldn't fill in their name. Normally the Claude account name is applied automatically and no action is needed. In the exception case, the fix is to go to the course, claim the award, and enter the name by hand. Stored quiz passes mean no work has to be repeated to receive the completion badge.